The dashed-line example in the PowerPoint XML reference of the pitch-deck skill (Pitch Agent plugin, anthropics/financial-services repository) describes a horizontal line 1 point wide. All of its measurements are in EMUs, the unit PowerPoint XML uses for positions and sizes.

```xml
<p:spPr>
  <a:xfrm>
    <a:off x="500000" y="4500000"/>
    <a:ext cx="5000000" cy="0"/>
  </a:xfrm>
  <a:prstGeom prst="line">
    <a:avLst/>
  </a:prstGeom>
  <a:ln w="12700">
    <a:solidFill>
      <a:srgbClr val="E67E22"/>
    </a:solidFill>
    <a:prstDash val="dash"/>
  </a:ln>
</p:spPr>
```

Setting `cy="0"` gives the shape no height, which keeps the line horizontal. The value `w="12700"` equals 1 point. `E67E22` is a placeholder color that should be replaced with the template's brand colors.